Server-managed settings are one of two routes for configuring OpenTelemetry export from Claude Code cloud sessions in Anthropic-hosted environments. An administrator adds `CLAUDE_CODE_ENABLE_TELEMETRY` and the `OTEL_*` variables to the `env` block of the organization's server-managed settings, and Claude Code fetches them at startup wherever those settings apply. The route has a gap: Claude Tag sessions aren't configured by it, so their telemetry variables have to go in the cloud environment's own variables.

```json
{
  "env": {
    "CLAUDE_CODE_ENABLE_TELEMETRY": "1",
    "OTEL_METRICS_EXPORTER": "otlp"
  }
}
```